The conversation loop of a home-renovation planning assistant, written in Rust, saves each Claude reply as a plain string from `message.text()` and feeds that string back as history. That was written before the developer enabled compaction, the Claude API's beta context-management feature (header `compact-2026-01-12`, called through `client.beta().messages()`).

With compaction on, a response can hold compaction blocks in addition to text. `message.text()` yields the text and leaves those blocks behind, so a history rebuilt from it loses them. The Rust SDK (`anthropic` crate, in beta) has a direct fix: hand the entire response object to `add_message`.

```rust
let message = client.beta().messages().create(&params).await?;
println!("{}", message.text());
params = params.add_message(message); // compaction blocks stay in the history
```

`params` is the `MessageCreateParams` from `anthropic::types::beta::messages`, declared with `let mut`. The text is still fine for display to the homeowner; the conversation history gets the whole `message`.